`system` and `track` are two options of the Code Modernization plugin's early-access live progress pane. `system` names the system to follow, using letters, digits, `-` and `_`. Its default is the first system under `analysis/`, or else the first under `legacy/`. `track` defaults to `auto`, which follows whichever way the commands are working on the system. Setting it to `transform`, `uplift` or `reimagine` pins that one.